A student advisor meets a sophomore who works two jobs to cover tuition and cannot pay for a private tutor. The advisor wants to know whether anyone is trying to bring individual help to students in that position.

Praxis AI was built around that aim, according to its CEO, David James Clarke IV. In Anthropic's case study on Praxis, he said, "There's a clear link between a student's access to tutoring and a student's success. Students with tutors graduate faster and get better jobs." He described professors stretched thin, teaching six classes and coaching sports teams at many universities, and noted that not every student can afford private tutors. Praxis wanted to make that level of personalized guidance available to everyone. Its method is digital twins of professors: virtual teaching assistants built with Claude in Amazon Bedrock.